**Q: I've built on several real-time SDKs and usually need a way to pass app-specific data between participants. What does the Zoom Video SDK for Windows offer, and where do incoming messages land?**

It offers the command channel, the `IZoomVideoSDKCmdChannel` singleton returned by `sdk->getCmdChannel()`. Use `sendCommandToAll` to send custom data to everyone, or `sendCommand` to address a single user. Incoming commands arrive in the `onCommandReceived` callback of your `IZoomVideoSDKDelegate` implementation, which gives you the sending user and the command string. This example comes from the video-sdk skill of the partner-built Zoom plugin in Anthropic's knowledge-work-plugins repository:

```cpp
IZoomVideoSDKCmdChannel* cmdChannel = sdk->getCmdChannel();
cmdChannel->sendCommandToAll(L"custom-data");
cmdChannel->sendCommand(user, L"private-data");

void onCommandReceived(IZoomVideoSDKUser* sender, const zchar_t* cmd) override { }
```